**Design note: grouping Claude Enterprise audit log rows in an activity report**

An internal activity report built on Claude Enterprise audit logs, a feature limited to Enterprise organizations, needs a key for grouping related rows. The obvious candidate is the entity, the object an event affects, described in the `entity_info` column by a `type` and a `uuid`. That key suits some events and fails for others.

**Events grouped by entity.** A conversation's history is covered by `conversation_created`, `conversation_renamed` and `conversation_deleted`. All three point to the entity type `chat_conversation`, so the report joins them on the entity's `uuid` and orders them by `created_at`.

**Events grouped another way.** The tenant events `org_entra_tenant_linked` and `org_entra_tenant_unlinked` have no entity type, so the report groups them by `entra_tenant_id` from `event_info`. Organization data exports also lack an entity type. They appear as `org_data_export_started` at the start and `org_data_export_completed` at completion, and the report lists them in time order in a section of their own.

**Dates the event types were added.** The report's legend shows the listed date for each family:

| Events | Date added |
|---|---|
| The three conversation events | 2024-09-04 |
| The two data export events | July 15, 2025 |
| The two Microsoft Entra tenant events | 2026-11-23 |

**Scope.** Each export, requested by an Owner or Primary Owner, aggregates the past 180 days. A conversation created before that window can therefore show a deletion row with no matching creation row in the same export.